The Activity Feed in the Compliance API is a record of resource events, such as authentication, chat creation, file uploads, and administrative actions. It holds no prompt text and no model responses. For Claude Console workloads, and for Claude API workloads that authenticate with an API key, the Compliance API as a whole exposes no message content, with a single exception: flagged messages that the Safety Cases API returns.